"Prompting Claude Opus 5.5" and "Prompting Claude Opus 5.6" are two Anthropic guides that each compare a model with the Opus version before it. The first lists how Claude Opus 5.5 differs from Claude Opus 5: effort calibration, prompts written for thinking disabled, user-facing progress updates, safeguard refusals, and tools for complex visual inputs. The second lists how Claude Opus 5.6 differs from Claude Opus 5.5: effort, research and long agent tasks, progress updates, the detail and length of written work, and safeguard refusals.